**If I leave streaming off in the Claude Agent SDK, what messages do I still get?**

*I'm new to this and worried I'll miss something important by not enabling partial messages.*

You lose only one kind. Without `include_partial_messages` (Python) or `includePartialMessages` (TypeScript), the Claude Agent SDK yields every message type except `StreamEvent`, the wrapper for raw incremental API events. The common ones you'll still see are:

- `SystemMessage`, for session initialization
- `AssistantMessage`, for complete content blocks such as text or tool calls
- `ResultMessage`, for the final result
- a compact boundary message, marking when conversation history was compacted

Enable partial messages when you want updates while text and tool calls are still being generated.